**Quality is what I care about most, so shouldn't I just pin Claude Opus 4.8 to `max` effort everywhere? The top setting has to give the best results.**

Not necessarily. On Claude Opus 4.8, `max` is the highest level of the effort parameter, which trades intelligence against token spend, and it can deliver performance gains in some use cases. It has two drawbacks, though. The additional tokens might bring diminishing returns, and the setting can sometimes be prone to overthinking.

Test `max` on your intelligence-demanding tasks and see whether the gain shows up. For most coding and agentic use cases on Claude Opus 4.8, the best setting is `xhigh`, one level down.